**Code review: a start command for a Claude Code self-hosted runner**

A teammate is trying self-hosted environments, the public beta on Team and Enterprise plans that runs Claude Code cloud sessions on your own hosts. They wrote the secret file as root with `umask 077` and plan to run this as an unprivileged user:

```bash
claude self-hosted-runner --environment-secret-file '/etc/claude/environment-secret'
```

*Secret file ownership.* Only the user who created that file can read it. The unprivileged runner will exit with `error: Failed to read environment secret file <path> (EACCES: permission denied, open '<path>')`. Create the directory and the file as the runner's user, in a location that user can write to instead of `/etc/claude`, and give that path to `--environment-secret-file`. Any path readable by the runner process is acceptable.

*Missing `--base-dir`.* With no base directory specified, the runner falls back to `/workspace`. That works only when `/workspace` already exists and is writable, or when the runner starts as root. Otherwise the runner never registers: it exits at startup with an error that names the directory.

*Choice of base directory.* The teammate suggested pointing `--base-dir` at their home directory. Please don't. The runner regards anything at `<base-dir>/<repo-owner>/<repo>` as its own clone and may reset it, overwriting or deleting files. Pass an absolute path reserved for the runner, one it can write to or create; it makes the directory at startup and puts repository checkouts and per-session directories inside.

*Missing `--lock-to-account`.* As written, the runner can accept sessions started by other people and execute them with this user's access to the machine. Add the flag with your claude.ai email, or harden the deployment before serving others.

Revised:

```bash
claude self-hosted-runner --environment-secret-file '<readable-secret-path>' --base-dir '<writable-dir>' --lock-to-account '<your-email>'
```